**What a `request completed` line contains**

Each `request completed` line that `mcp-proxy`, the proxy of a Claude Enterprise MCP tunnel stack, writes to its log has two fields that matter for a test. `request_host` holds the connector's hostname, such as `docs.abc123.tunnel.anthropic.com` for the connector URL `https://docs.abc123.tunnel.anthropic.com/mcp`. `status` holds the response that your MCP server gave. When the line for your connector shows `200` or `202` at the time of the request, the tunnel works.